A vice president on a deal team sees analysts lose their evenings to documents that must be built fast and then checked by senior bankers. He wants to know which of those jobs Claude suits. Anthropic's guide "Claude for the financial industry" says that in investment banking and private equity Claude speeds up the drafting, saving analysts hours and reducing deal cycle times.

The guide lists four use cases: pitch book drafting; comps tables (comparable-company tables) and valuations support; CIM (confidential information memorandum) and teaser creation; and LBO (leveraged buyout) model build and analysis. Anthropic describes the list as illustrative rather than exhaustive, so other deal work may fit too. He can match his analysts' workload against these four items and have Claude do the drafting while senior bankers continue to review the documents.